**`app.connect()` and `useApp()` in MCP Apps**

`app.connect()` in vanilla JS and `useApp()` in React establish communication between Claude Desktop and an MCP App, an app rendered with a Model Context Protocol (MCP) tool call. The app must call whichever one fits its framework. Handlers should be registered before the connection is made. Until the app is connected, event handlers such as `app.ontoolinput` and `app.ontoolresult` aren't invoked.

```javascript
// Vanilla JS: register first, then connect
app.ontoolresult = (result) => {
  // Handle tool results
};

await app.connect();
```